**Q: Our company runs Claude Code on Bedrock. One of our MCP servers provides skills, and I'd like to use them. What has to be true for that to work?**

Claude Code 2.1.347 added skills from MCP servers, as a beta, on Bedrock, Vertex, Foundry and other clouds. Two conditions apply.

First, an admin has to set `disableDirectMcpSkills` to `false` in managed settings. The skills are available on these clouds only if that is done, so ask your admin if they don't appear.

Second, the addition did not cover `claude -p`. Runs started that way do not get skills from MCP servers on these clouds, even when the admin has changed the setting.